**Claude Duet: research preview and December 2026 release compared**

Anthropic opened the research preview of Claude Duet, its proactive agent for work, to startups, founders, and small businesses first, and later to more users and countries. The company said that what it learned shaped the December 10, 2026 release, which runs on Claude Opus 5.5 by default, in four ways. The descriptions below are Anthropic's own account.

| Area | In the research preview | In the December 10, 2026 release |
|---|---|---|
| Check-ins and approvals | It occasionally raised things that didn't need attention, or asked too often for approval of routine tasks. | It asked about a third less often before starting email, calendar, and document-related work. When it needs a decision, it includes a recommendation. |
| Visibility | At first, users couldn't see it navigating a website, so a task like signing in may have stalled. | Users can watch its browser, take over at any time, and hand it back after a step like signing or paying. |

Those rows cover two of the four changes: interrupting less often and showing more of what it is doing. A third change is finishing more of the work. The fourth is deeper integration with other Claude products. A user can start a project or a Claude Code session from the app and choose what it can read and act on. Claude Duet can message those sessions and projects without a permission card each time, with Auto mode checking each message, and it is designed to still ask about significant requests.

Sign-in support came with conditions. Using logins saved in 1Password works in eligible countries, and the built-in password manager was something Anthropic said it planned to add soon. The browser and secure form are designed not to see credentials.